A property management company is opening a new branch, and its systems administrator wants a script to create a separate contact directory for the branch's support agents, see which directories exist already, and later change or remove one.

In the Zoom Contact Center API these directories are address books. The Contact Center reference of the Zoom plugin, a partner-built Claude plugin in Anthropic's knowledge-work-plugins repository, lists five operations for them, relative to the base URL `https://api.zoom.us/v2`:

```
GET    /contact_center/address_books                   listAddressBooks
POST   /contact_center/address_books                   createAddressBook
GET    /contact_center/address_books/{addressBookId}   getAddressBook
PATCH  /contact_center/address_books/{addressBookId}   updateAddressBook
DELETE /contact_center/address_books/{addressBookId}   deleteAddressBook
```

Listing and creating share the collection path and differ only by method. Reading, updating and deleting act on one address book, so its ID goes into the path as `{addressBookId}`. She lists first with GET, then creates the branch's book with POST.